Setting up a new test from Claude, or copying a campaign that already exists, falls to a small group of tools in one Claude marketplace plugin. For an A/B campaign the tool is `create_ab_campaign`, and for a split URL campaign it is `create_split_url_campaign`. Duplicating a campaign goes through `clone_wingify_campaign_tool`, while working out a sample size uses `calculate_sample_size_tool`. All four belong to Wingify, a plugin for analyzing experiments and managing testing campaigns.